While reading firewall logs, a backend developer named Aaliyah sees her laptop contacting GitHub whenever she works on code in Claude Desktop. Her company applied the strictest example configuration, so she suspects that a setting was missed.

The traffic is expected. The Locked down security profile for Claude Desktop on third-party (3P) is a set of configuration keys for air-gapped or maximally restricted environments, and Code sessions still make two kinds of outside connection under it. The app reads pull request status from GitHub, using the user's own `gh` sign-in, which here is Aaliyah's. It also fetches from the repository's `origin`.

An administrator planning network rules for this profile should count GitHub and each repository's `origin` as destinations for Code sessions, alongside the inference endpoint, the OTLP collector, and `downloads.claude.ai` unless the offline installer is deployed.